`/mnt/memory/` is where memory stores are mounted for an agent in Claude Managed Agents (beta). Files under that path stay readable and writable in a `limited` cloud sandbox, to the extent that each store's access mode permits. The memory store errors for `limited` sandboxes, such as the 403 on creating or updating memories, concern only Claude API calls and leave file access through the mount untouched.